A contingency of typically 10-15% is recommended in campaign briefs from Anthropic's Marketing plugin, provided the user gave a budget. That budget is also divided by channel or activity and split between production and distribution costs. The brief then names 2-3 risks (timeline, audience mismatch, and channel underperformance are the examples) and pairs each with a mitigation. It finishes with immediate actions, required stakeholder approvals, and key decision points. These are the last three sections defined by the campaign-plan skill.